**A colleague told me Anthropic's sample skill for Word documents even tells Claude to keep its code short and cut the print statements. Is that true?**

Yes. The example DOCX skill, a SKILL.md file of custom instructions for Claude that Anthropic reproduced in its November 19, 2025 article "How to create Skills", has a part headed "Code Style Guidelines" and marked **IMPORTANT**. It applies when Claude generates code for DOCX operations, and it has three rules:

- "Write concise code"
- "Avoid verbose variable names and redundant operations"
- "Avoid unnecessary print statements"

The wording of the last rule targets print statements that are unnecessary, so it does not forbid printing altogether.